**Q: Claude Fable 5.2 at `high` effort seems to think before nearly every reply. I thought adaptive thinking was supposed to skip it sometimes?**

What you see matches how that model behaves. Claude Fable 5.2 thinks ahead of almost every reply when effort is `high` or higher. Effort is the Claude API setting for how many tokens Claude spends on the whole response, and that covers how often and how deeply it thinks. Under adaptive thinking, Claude still determines for each request whether to think, and for Claude Fable 5.2 at those effort levels the outcome is nearly always to think. "Almost every" is not "every", though, so an occasional reply can come without thinking, and your code shouldn't assume it is always present.